**Beta header present, request still rejected**

A linked billing request to the Claude API can include the `user-profiles-billing-2026-10-01` beta header and a valid user profile ID and still receive an uncoded `400 invalid_request_error`. Several causes share that status and type in this beta, so the response has no code to single one out. Among them is a required field left out of the policy that says who pays, or a field whose value isn't valid. The remedy in that case is to correct the request's `billing_policy`.